Turning a Claude Code plugin off, switching it back on, or removing it can be done inside the Claude Desktop app. In a local session in the Code tab, one option is the sidebar, where you click **Customize** or **Plugins**. The other option starts from the **+** button by the prompt box and applies when its menu lists **Plugins**: open that entry and choose **Manage plugins**.